**A teammate says she attached our support Bundle to channels by name, so that one rule handles lots of them. My audit output shows no trace of it. Did her change fail?**

The audit output can't tell you either way. A Claude Tag Bundle, which is a named set of access such as connectors and repositories, can be attached through a rule that covers many channels. The Claude Tag API doesn't show that attachment among the Bundle's targets, because targets show only channels and workspaces. An absent entry is therefore the expected result. Look for her rule in claude.ai, and make that check a standing part of the audit. The API is in beta and is available to Claude Enterprise organizations only.